**Porting a schema-based extraction service**

*We extract invoice fields with structured outputs and also use strict tool use. What needs review for Claude Opus 5.6?*

Two things, and both apply to both features. First, the schemas: Claude Opus 5.6 returns a 400 error for most keywords that aren't part of JSON Schema. Remove or replace keywords such as `nullable`, even where Claude Opus 5.5 accepts them.

Second, the response handling. In rare cases a response doesn't match the schema, and it can then carry the stop reason `schema_enforcement_failed`, which Claude Opus 5.5 never returns. Check the stop reason and handle that failure before parsing JSON or running a strict tool call. Amazon Bedrock returns an error for this case instead of the stop reason.